At a manufacturer with several Slack workspaces in one Enterprise Grid, an administrator named Kwame inspects a shared channel through the sales workspace and finds a Claude setting he never stored there. He wants to know where it was set.

The beta Claude Tag API answers this in the channel object's `sources`, which names the settings level behind each value. A source of `type: "slack_grid_channel"` (`BetaClaudeTagSlackGridChannelSettingSource`) means the value comes from the same channel as it is set up under another workspace of its Enterprise Grid. The source's `slack` field holds Slack's own identifiers for the channel under that other workspace:

```json
{
  "type": "slack_grid_channel",
  "slack": {"channel_id": "C0456EFGH", "workspace_id": "T0123ABCD"}
}
```

A channel shared across the Grid keeps one Slack channel identifier in every workspace that sees it, so Kwame looks at `workspace_id` to tell which workspace is meant.